**Q: I'm new to this and can see events streaming from my Claude Managed Agents session. Where is the text that the agent actually wrote?**

It comes in events whose type is `agent.message`. Each one has a `content` list of blocks, so loop over `event.content`, keep the blocks whose `block.type` equals `"text"`, and read `block.text` from them. In Python, with `stream` opened by `client.beta.sessions.events.stream(session_id)`:

```python
for event in stream:
    match event.type:
        case "agent.message":
            for block in event.content:
                if block.type == "text":
                    print(block.text)
```

A release agent's drafted note, for example, would be printed by this case. The stream method is under `client.beta` because Managed Agents is in beta.